# Scenario: two tenants, one event type and an anonymous caller

An MCP server offers `incident.created` by webhook under SEP-3415, the MCP Events Extension proposal (created 2026-10-05, status Final). Webhook subscriptions are created with `events/subscribe` and identified by four values: the principal (the authenticated subject), `delivery.url`, `name` and `arguments`. The following calls arrive in order.

1. **Tenant A subscribes** with `{ "severity": "P1" }` and its own callback URL. The server creates a subscription.
2. **Tenant B subscribes** to the same name with the same arguments. The result is a second, distinct subscription, because the key also covers `principal` and `delivery.url`. Tenant A's subscription is untouched.
3. **An anonymous caller** guesses tenant A's URL, name and arguments and sends `events/unsubscribe`. The server MUST reject the call with `Forbidden`. Both `events/subscribe` and `events/unsubscribe` MUST carry an authenticated principal. Without one in the key, `(delivery.url, name, arguments)` would be guessable, and anyone could remove another tenant's subscription or rotate its secret.
4. **Tenant A subscribes with different arguments**, intending to edit its filter. Nothing is edited. The four key components cannot change during a subscription's lifetime, so a call that differs in any of them addresses a different subscription. Tenant A now holds two.
5. **Tenant A calls `events/unsubscribe`** with the original values and completes the change. Unsubscribing the old subscription and subscribing the new one is the procedure for altering what is watched or where events are delivered.

The third call has a consequence for server design. An MCP server with no authentication cannot supply a principal, so it may not offer webhook delivery. It may still offer poll delivery through `events/poll` and push delivery through `events/stream`.